# Worked example: bounding a long research session in Claude Code

Suppose a developer starts a Claude Code session to survey dozens of libraries. The work involves many web searches, many subagents (helper agents that Claude delegates tasks to) and an MCP server with slow tools. Four changes in Claude Code 2.1.212 (July 17, 2026) shape that run.

**Searches.** The release limited WebSearch tool calls across the whole session, 200 by default, to stop runaway search loops. The developer expects heavy searching and raises the number through `CLAUDE_CODE_MAX_WEB_SEARCHES_PER_SESSION`.

**Delegation.** It also capped subagent spawns per session, again at 200 by default, to stop runaway delegation loops. The developer wants a tighter bound and overrides it with `CLAUDE_CODE_MAX_SUBAGENTS_PER_SESSION`.

```bash
export CLAUDE_CODE_MAX_WEB_SEARCHES_PER_SESSION=400
export CLAUDE_CODE_MAX_SUBAGENTS_PER_SESSION=50
claude
```

With these values the session has 400 searches and 50 subagent spawns. Running `/clear` resets the subagent budget.

**Slow MCP tools.** One of the developer's MCP tools takes about five minutes. Version 2.1.212 made any MCP tool call that runs longer than 2 minutes move to the background automatically, so the session stays usable while the call finishes. The developer keeps the default. Changing the threshold, or turning the behavior off, is done with `CLAUDE_CODE_MCP_AUTO_BACKGROUND_MS`.

**Permissions for the subagents.** The developer cannot count on the Task tool's `mode` parameter to give these subagents a different permission mode. That parameter was deprecated in 2.1.212 and from then on was ignored. By default a subagent inherits the permission mode of its parent session, so the developer picks the mode for the main session with the subagents in mind.